**Q: Which environment variables does the Node.js orchestrator in the Zoom plugin's REST + webhooks guide expect?**

The guide "Automatic Skill Chaining: REST API + Webhooks" lists six: `ZOOM_ACCOUNT_ID`, `ZOOM_CLIENT_ID`, `ZOOM_CLIENT_SECRET`, `ZOOM_HOST_USER_ID`, `ZOOM_WEBHOOK_SECRET` and `PORT`. In the example, the first three are used to obtain an access token from `https://zoom.us/oauth/token` with the `account_credentials` grant type. `ZOOM_HOST_USER_ID` names the user under whom meetings are created. `ZOOM_WEBHOOK_SECRET` is the HMAC key for checking webhook signatures and answering URL validation. `PORT` sets the listening port, and the code falls back to 3001 when it is unset:

```js
app.listen(process.env.PORT || 3001, () => {
  console.log('orchestrator listening');
});
```